**Worked example: one cancellation request, from message to reply**

The Claude Cookbook recipe "Creating a customer service agent with client-side tools", published April 3, 2024, builds a support chatbot in Python with the `anthropic` library, and its code sets `MODEL_NAME = "claude-opus-5-5"`. Its client-side tools are functions in the application's own code that run when Claude asks for them. With three of them, the chatbot looks up customer information, retrieves order details and cancels orders. The steps below follow the cancellation in the recipe's printed sample run.

1. The user wrote "Please cancel order O1 for me."

2. Claude's first response ended with the stop reason `tool_use`, meaning that it wanted a tool to run. The content had two blocks, a text block first and then a `tool_use` block:

```
id='toolu_01W3ZkP2QCrjHf5bKM6wvT2s'
name='cancel_order'
input={'order_id': 'O1'}
```

From the three tools on offer, Claude had picked `cancel_order`, and it copied the required `order_id` out of the user's sentence.

3. The application ran its simulated function:

```python
def cancel_order(order_id):
    # Simulated order cancellation
    if order_id in ["O1", "O2"]:
        return True
    else:
        return False
```

The result was a bare boolean, printed as `true`.

4. That result went back to Claude, and the second response stopped with `end_turn`. It held one text block: "Based on the confirmation received, your order O1 has been successfully cancelled. Please let me know if there is anything else I can assist you with."

The tool supplied no wording of its own, so the customer-facing sentence came from Claude. The recipe's driver function, `chatbot_interaction`, printed this text as the final response and returned it.